`include_inherited`, the query parameter that asks the Claude Tag API for settings after inheritance, can fail in two ways. It produces a `400` if its value isn't a boolean, and also if it accompanies a setup or an update, requests whose responses always hold stored values. It produces a `503` if it's `true` and the API can't read one of the levels that settings are inherited from; the fix for that case is to send the request again. The Claude Tag API is a beta for Claude Enterprise organizations only.